Priya maintains several Zoom apps for a consultancy. She wants to export an existing app's definition, check an edited copy and apply it back to the app, and she needs to know which permissions to request.

Zoom calls that definition an app manifest, and the permissions are granular OAuth scopes. The partner-built Zoom plugin for Claude, in the anthropics/knowledge-work-plugins repository, lists them in `skills/oauth/references/granular-scopes.md` under Marketplace > Manifest:

| Endpoint | Scopes |
|---|---|
| Export an app manifest from an existing app | `marketplace:read:app`, `marketplace:read:app:admin` |
| Validate an app manifest | `marketplace:read:app`, `marketplace:read:app:admin` |
| Update an app by manifest | `marketplace:write:app`, `marketplace:write:app:admin` |

Exporting and validating share the same read scopes, so Priya covers both steps with `marketplace:read:app` or its `:admin` form. Only the final update needs `marketplace:write:app` or `marketplace:write:app:admin`.